Because the API adds `/v1/traces` itself when it delivers spans, that per-signal path is left off the base URL of an Anthropic OpenTelemetry destination. A prefix in front of it, such as `/otlp`, is allowed. Some collectors accept traces on a different path, and for those a second setting, `traces.endpoint_url`, should be set in addition to the base URL. In the Anthropic Terraform provider, the base URL is the `endpoint_url` argument of the `anthropic_beta_telemetry_destination` resource.